The `fallback` block in a server-side fallback response follows a declined attempt, and its `trigger.category` field states that attempt's category. The category is needed because `usage.iterations` lists a declined attempt's tokens in every case, billed or unbilled. For an attempt that declined before any output, only the billed categories produce a charge. Server-side fallback is in beta on the Claude API and retries a refused request on another model.